The Claude API Go SDK has no per-status exception classes; `*anthropic.Error` covers a 404, a 429 and every other non-2xx response alike. A most-specific-first catch chain, as written in Python with `NotFoundError` and then `RateLimitError`, therefore has no Go counterpart. The distinguishing information sits in the error's `StatusCode` field.

```go
var apierr *anthropic.Error
if errors.As(err, &apierr) {
    switch apierr.StatusCode {
    case 404:
        // bad model ID / resource
    case 429:
        // back off and retry
    }
}
```